An IT administrator at a retail company reviews each add-on that staff ask to use with Claude. A colleague has requested a shopping-related one, and his first question is simple: does it only look things up, or does it also change things?

The request is for droplinked, a plugin in the Claude marketplace for discovering and verifying products across droplinked's KYB-attested merchant network. Its listing answers his question with one phrase: "Read-only agentic-commerce discovery." By that description, the plugin reads information for the purpose of discovery and does not write it.

The names of its seven listed tools are consistent with the description, since each begins with `find`, `get` or `verify`. Examples are `find_inventory`, `get_feed` and `verify_brand_attestation`. He can record the plugin as read-only according to its marketplace listing.